Imagine two Claude Tag Bundles attached to the same channel, one allowing `uploads.example.com` and one blocking it. The block wins, because both sit at the same level. Now move the blocking Bundle up to the workspace: the channel's allow entry takes priority. These outcomes follow the order of precedence for matching domain entries and credentials, and they are why keeping a host blocked everywhere means checking every Bundle. Only Claude Enterprise organizations can use the beta Claude Tag API.